**`execution_identity` in AWS SDK package 0.8.0 (TypeScript)**

`execution_identity` was added to Managed Agents agents in version 0.8.0 of the AWS SDK package in Anthropic's TypeScript SDK repository (`packages/aws-sdk` in `anthropic-sdk-typescript`). The addition was an API feature released on 2026-10-14. It was one of two features in 0.8.0, the other being native support for OpenTelemetry tracing in the client.